The ip-legal takedown skill (anthropics/claude-for-legal) tells non-lawyers preparing a DMCA takedown where to find counsel. It points first to the professional regulator's referral service: the state bar in the US, the SRA or Bar Standards Board in England & Wales, the Law Society in Scotland, Northern Ireland, Ireland, Canada or Australia, or the jurisdiction's equivalent. It also names the ABA IP section referral roster in the US, and law school IP clinics for individual creators and small businesses.